**Which ID goes in the archive URL?**

*I have a memory store ID, a session ID and some other ID from my dream. Which one does the Claude API want when I archive it?*

Use the dream's own ID. The Archive a Dream endpoint, `POST /v1/dreams/{dream_id}/archive`, has a single path parameter called `dream_id`. It is a string that identifies the dream to archive, and it has the form `drm_...`. The memory store and session IDs don't belong in this URL.

With the ID stored in `DREAM_ID`, the address is:

```
https://api.anthropic.com/v1/dreams/$DREAM_ID/archive
```

The dream must be `completed`, `failed`, or `canceled`, and archiving can't be undone. This endpoint is part of the Dreams API, which is in research preview.